An email newsletter tool writes subject lines with the Claude API. Its Python code grabs the first item of the reply, and once in a while it crashes because there is no first item. The HTTP call itself raised nothing.

This pattern usually means a refusal, a request that Claude declined. The Claude API returns a refusal as a 200 response, so error handling for failed calls doesn't fire. When the refusal comes before any output, the `content` array is empty.

The fix is a change of order: test `stop_reason` first, then read `content`. With the response parsed into a Python dictionary named `body`:

```python
if body["stop_reason"] == "refusal":
    print("This request was declined.")
else:
    content = body["content"]
```

The newsletter tool now reaches `content` only after it has ruled out a refusal.